**Q: We're a small team and reviews are a bottleneck. Could Claude be the one who approves our PRs so we can merge faster?**

No, approval has to come from somewhere else. In Claude Code Action, Claude cannot approve pull requests, and the documentation says this is for security reasons. Claude also cannot submit formal GitHub PR reviews. It can still review code in the ordinary sense: it analyzes the changes in a pull request and provides detailed feedback, which it delivers by updating its single initial comment. That feedback can help your human reviewers, but it is neither a formal GitHub review nor an approval.